**Probing a live destination without altering it**

Devon administers his company's Claude organization and is wary of touching the production telemetry destination. He worries that a failed check could switch it off or spoil its recorded delivery status, so he has considered registering a throwaway copy just for experiments.

The copy is unnecessary. The Claude API's beta endpoint `POST /v1/organizations/telemetry_destinations/{destination_id}/test` sends a single `anthropic.test` span and reports the answer, and it leaves the destination as it was. The destination's configuration, its `state` and its `delivery_health` do not change as a result of the test.

This holds in both directions. A `failure` result does not worsen `delivery_health`, and a `success` result does not improve it or change `state`. Devon therefore reads the outcome from `result.type` in the test response and does not expect to see it reflected in those destination fields.